**Picking a display value from the desired result**

Start from what the interface should receive in Claude Opus 5.5's progress update blocks (beta `thinking` blocks with notes between tool calls). For note text that can be recognized as an update, choose `"updates"` and send the `thinking-display-updates-2026-08-18` beta. If update text indistinguishable from reasoning is acceptable, `"summarized"` does that. A single thinking title at most per block comes from `"titles"`. Wanting no text calls for no change, since supported models default to `"omitted"`. All of these are values of the Claude API's thinking `display` setting, and none rules out a blank block.